A software engineer who solves Putnam problems on weekends sees four checkers approve his proof and one object. Should the lone objection worry him? He is using math-olympiad, the Claude Code plugin for competition math in the anthropics/claude-plugins-official repository, on Sonnet.

According to the plugin's `model_tier_defaults.md`, the Sonnet vote budget is 5 verifiers, agents that attack the proof and vote on it. The threshold is 4 confirms or 2 refutes. His result of four confirms meets the bar, so the single objection does not sink the proof. The file gives its rationale in two short sentences: "4-of-5 tolerates one flake. 2 dissents is signal." One unreliable vote is absorbed by design, while a second refuting vote is treated as real evidence of a problem and is enough to reject the proof.